`notes_last_updated` is the HubSpot contact field that HubSpot labels "Last Activity Date", according to the HubSpot reference of the lead-triage skill in Anthropic's small-business plugin. The skill reads it for the recency penalty, the points subtracted from a lead's composite score when activity was recent. The same reference warns that the contact object has no field called `hs_last_activity_date` and tells Claude not to look for one.